**Send as: Authorization: Bearer**

**Authorization: Bearer** is an option under **Send as**, which some forms of Claude's **Add custom connector** dialog show for choosing the header that carries an API key to a remote MCP server. With this option selected, Claude adds the `Bearer ` scheme itself, so you enter the key alone. This differs from **Request headers**, where Claude sends exactly what you type and adds no prefix.